**Self-test with answers: status and scope of Claude streaming refusals**

A streaming refusal occurs when a safety classifier stops a Claude response mid-stream for a possible policy violation. Decide on an answer to each item before reading the explanation.

**1. A release checklist has one cell for the status of streaming refusals. What belongs in it?**

The cell needs two entries, because the status follows the API. The Messages API is marked Available, and Managed Agents is marked Beta.

**2. Does the beta label mean that refusals in Managed Agents are opt-in?**

No. The behavior is always on in both APIs.

**3. A team runs Managed Agents on Claude Platform on AWS. Are streaming refusals listed there, and for which models?**

They are listed, in beta, for all models. Claude Platform on AWS and the Claude API are the only two platforms with a Managed Agents entry.

**4. A second team deploys on Amazon Bedrock (bedrock-runtime) and plans to add Microsoft Foundry. Which API's refusal handling is listed for those platforms?**

Only that of the Messages API, where a stopped stream ends with `stop_reason` `"refusal"`. The same is true for Amazon Bedrock itself and for Claude Models on Google Cloud, in both the Anthropic managed and Google managed forms.

**5. A Managed Agents `session.status_idle` event has `stop_reason.type` set to `"end_turn"`. Can the app mark the turn as completed normally?**

Not on that value alone. Refused turns can carry `"end_turn"`, so the app also looks at `stop_details`. If that field isn't `null` and its `type` is `"refusal"`, the turn was refused.